**For capacity planning, can I leave customer-paid traffic out of my numbers?** *It's their bill, so presumably it's their throughput.*

Keep it in. Linked billing (in beta on the Claude API) moves the charge to the customer's Claude organization and leaves execution where it was: the request runs in yours, the app operator's. Your rate limits govern it, along with your usage tier, your model access, and your service tier. Your data retention settings and encryption keys apply as well. A request marked for the customer therefore meets the same rate limits as one that you pay for yourself, even though Anthropic bills it to the customer at the customer's own rates.